The Primary Owner of a HIPAA-ready Claude Enterprise plan can apply the HIPAA configuration to Claude Code (local mode) and Cowork (local mode). Doing so is an alternative to setting up a separate organization without zero data retention (ZDR) in order to reach Covered Models, such as Claude Fable 5, which require 30-day data retention and aren't accessible with ZDR enabled. The Anthropic account team has to turn the configuration on first, before the Primary Owner can apply it.